Sam finds an unexpected change in the main checkout of a repository. The only recent work came from a Claude Code session that was isolated in its own worktree, on a build machine still running v2.1.216. The changed file happens to be the target of a symlink.

That version can explain it. Claude Code's worktree-isolation guard checks writes and command working directories so that isolated sessions and worktree-isolated subagents don't touch the shared checkout. Before v2.1.217, the guard compared how paths were spelled and didn't resolve symlinks, so a write routed through a link could end up in the shared checkout.

Sam should upgrade the machine to v2.1.217 or later. On those versions the guard resolves symlinks before checking, and if resolution fails it blocks the write with a message that the path `cannot be safely resolved`.